`workspace:manage_tunnels` is the scope that a federation rule needs so that the setup component of an MCP tunnel on Claude Platform (research preview) can use the Tunnels API. Without it, the Tunnels API returns `403` even after a successful token exchange. The same `403` occurs when the rule's service account isn't a member of the tunnel's workspace. Set the scope and add the service account to that workspace.